**Suppose my timeout is shorter than the answer needs. On a non-streaming call, I still get whatever text was finished, right? Python SDK.**

No, nothing comes back from that attempt. In the Anthropic Python SDK, when the expected latency of a non-streaming request is longer than the timeout, the client ends the connection and retries, and it does so without receiving a response from the Claude API.

The default timeout for non-streaming requests is 10 minutes, and timed-out requests are retried twice by default. The exception for a timeout is `APITimeoutError`. Set the `timeout` option above the time that you expect the request to need, or consider the streaming Messages API for longer-running requests.